**Changing an EFS workspace's bucket in the Admin API**

Changing a bucket moves a workspace from one customer-owned storage bucket to another under Enterprise Frontier Safeguards (EFS, in beta). Through the Admin API, register the new bucket and activate it, then send the attach request with the new bucket's ID. If `transcripts_storage`, the field for where Transcripts and Safety Cases go, names the old bucket, set it to the new ID in that same request. Don't detach the old bucket first, or new Sealed Safety Data can go to Anthropic-managed storage.